**If I archive a certificate on my tunnel, is it deleted for good? I'd like it to stop being trusted, but I don't want to lose track of it.**

Archiving does what you want. Anthropic trusts a set of certificates for each tunnel, and the Archive Tunnel Certificate endpoint of the Claude API's Tunnels API takes the chosen certificate out of that set. The certificate record itself is retained rather than deleted.

The call is `POST /v1/tunnels/{tunnel_id}/certificates/{certificate_id}/archive` with the required `anthropic-beta: mcp-tunnels-2026-06-22` header. One caution: if the certificate is the tunnel's last non-archived one, the tunnel rejects MCP traffic until a new certificate is added. The Tunnels API is in research preview and may change without a deprecation period.